A graduate studying for the bar wants to change one preference in her study setup. She has never enjoyed digging through folders for text files, and she doesn't want to sit through an interview again for something so small.

She can simply say what she wants. The law-student plugin in Anthropic's claude-for-legal repository stores her preferences in a practice profile, a config file written by its cold-start-interview skill. The note that closes that interview tells students they can always ask for a change in ordinary words, and it gives two sample phrasings:

- "update my playbook to prefer X"
- "change my escalation threshold to Y"

X and Y stand for whatever value she wants. According to the note, the relevant skill will then write the change, so she doesn't have to open the file herself. Editing the file directly remains available if she later prefers it.